Claude Platform lets code reach the same Claude models that claude.ai and Claude Code use. Building on it starts with deciding who operates the agent loop, the cycle in which tools are run on an agent's behalf. On the Messages API, the developer runs that loop. With Claude Managed Agents, the loop, the tools and the sandbox are run for the developer.